**Deprecating a plugin in a Claude Code marketplace**

An owner who wants to flag a plugin as deprecated while leaving it listed will find no field for it: Claude Code marketplaces don't have a deprecated status. What remains is to retire the plugin. First, its entry is taken out of `marketplace.json`, the file that lists the marketplace's plugins. Second, the removed name is mapped to `null` in `renames`. As a third step that can be skipped, the owner may set `forceRemoveDeletedPlugins`.